Priya set up alerts on her build host, left a task running over a long weekend with her laptop asleep, and heard nothing. On Monday she found Claude paused on a shell command. Her administrator had used `builtinToolPolicy` to set `Bash` to `ask`.

This is a known gap in Claude Code hooks, the commands that the engine runs on the host in a Claude Desktop SSH remote session. Some tool calls need an answer from Claude Desktop itself, and the `Notification` hook doesn't run for a call that is waiting for that check. Each such wait also delays the `Stop` hook, which fires when Claude finishes responding, by up to a week for a tool set to `ask` (the wait is 10 minutes before Claude Desktop 6.6395.0). For tasks that depend on such calls, Priya should keep the device awake and connected.